**Admin questions before rolling out Claude Tag for code work**

Claude Tag gives Claude its own GitHub identity, the Claude GitHub App, for code requests made in Slack channels. These questions come up when deciding where skills, tools, and automation should live.

**We keep a skill in one repository's `.claude/skills/`. Will every channel get it?**
No. A repository's skills apply only in sessions that have that repository. For a skill that every channel under a scope should have, use a skills repository.

**Every session in our data channel needs a database client. Where does it go?**
Sessions run in an isolated sandbox with a standard set of preinstalled tools. An admin can extend that set for a whole channel by adding install commands to the setup script of the environment its sessions run on. A tool that only one repository needs goes in that repository's `CLAUDE.md`.

**Will CI run on Claude's changes?**
Yes, in a repository granted **Read and write**. Claude sets off `push` workflows by pushing a branch and `pull_request` workflows by opening a pull request, as any author would.

**Can Claude change the workflows themselves?**
With **Read and write** access, files under `.github/workflows/` are treated like other files. Claude can edit them and open a pull request with the change.

**One of our pipelines starts from a `repository_dispatch` event. Can Claude send it?**
It can't. The request is refused with a `403` and the message "repository_dispatch is not permitted for this session type." Plan for something other than Claude to send that event.